Claude Sonnet 5.5's cost figures from Anthropic's benchmark runs of September 24, 2026, use $2 USD per million input tokens and $10 USD per million output tokens. Those are the same input and output prices that Anthropic uses for Claude Sonnet 5 in its Claude Platform guide to optimizing for cost and intelligence, so the two models share a per-token basis for input and output in those measurements.